A hardware shop owner counts her shelves by hand every Sunday with a clipboard and has no store system connected to Claude. She wonders whether Claude can plan her reorders at all.

It can. The restock skill in Anthropic's Small Business plugin (`small-business/skills/restock` in the `anthropics/knowledge-work-plugins` GitHub repository) treats a sales CSV plus a stock count as a fully supported input. Its reasoning is that many businesses count on a clipboard, and that is legitimate data.

She supplies her sales CSV and her count. On this fallback path, the sales velocity per item, the stockout dates, the reorder sizing, the purchase order and the vendor email all come out the same as they would with a connected store. The books entry is what changes form: it becomes an import file.